**Letting people see your site first when they sign up with Claude**

Without any extra step, the first page a new user meets after choosing to sign in to an MCP connector with their Claude account is Claude's approval page. Some developers would like their own site to come up ahead of it. The beta Claude sign-in option for connectors allows that: the developer's authorization server may insert a page of its own in front of the approval page, for example a "Continue with Claude" page. Adding one is left to the developer.